**What do I store as the final outcome of a workflow run? Sample payloads would help.**

Store the `result` of `workflow_run.status_ended`, which is always the last `workflow_run.*` event of a run in Claude Managed Agents (beta). When the workflow finishes running, the value is short:

```json
{"type": "completed"}
```

A failure nests an `error` object with its own `type` and a `message`:

```json
{"type": "error", "error": {"type": "timeout_error", "message": "..."}}
```

The outer `type` says how the run ended, and the inner one says which error occurred. Here `timeout_error` means that the run reached its lifetime limit. The `message` is safe to log. Note that `completed` doesn't say whether the work passed.